A faulty company-wide handler is disrupting Claude Code sessions at an insurance firm, and administrator Rahul wants to pause all configured automation until it's repaired. A separate team runs an application built on the Agent SDK and asks whether its own callbacks will go dark too.

Rahul sets `disableAllHooks` in managed settings, the only place that can disable managed hooks:

```json
{
  "disableAllHooks": true
}
```

With `true` set there, Claude Code disables every configured hook, including the managed ones. Hooks that the Agent SDK registers in process are the exception, and they keep running. That exception requires Claude Code v2.1.242 or later, so the application team confirms its version before Rahul rolls out the change.

The managed value also turns custom status lines and custom file suggestion commands off entirely, and `/goal` can't run until hooks are back.